A classifier refusal on Claude Platform happens when a safety classifier declines a request. Such classifiers can do this on some Claude models. The API returns the decline as a normal response and does not raise it as an error, so an application receives it along the same path as other responses.